`getVoicemailDetailsByCallIdOrCallLogId` is a Zoom Phone API operation that gets a user's voicemail details from a call log. It uses the GET method, and its path carries two parameters, `{userId}` and `{id}`. The final path segment is the singular `voice_mail`, unlike the plural `voice_mails` in the other voicemail paths. The operation appears under the Voicemails tag in the Phone reference of the Zoom plugin's rest-api skill, in the anthropics/knowledge-work-plugins repository.

```
GET /phone/users/{userId}/call_logs/{id}/voice_mail
```